A music-lesson marketplace keeps its encryption keys in one central AWS account, mostly as multi-region keys, plus a few in Google Cloud KMS. Its cloud engineer would like to use one of them for the team's Claude workspace.

Claude Platform on AWS supports customer-managed encryption keys (CMEK), but with specific requirements:

* The key must be an AWS KMS key. Google Cloud KMS and Azure Key Vault keys cannot be registered.
* It must be a single-region key.
* It must be in the same AWS account and the same region as the workspace it is attached to.
* Its key policy must grant access to the `aws-external-anthropic.amazonaws.com` service principal.

The multi-region and Google Cloud keys don't qualify, nor do keys outside the workspace's account. The engineer creates a new single-region KMS key beside the workspace, then registers and attaches it in the Claude Console.